**Sizing memo: choosing values for a code-review fleet**

*Context.* We run review agents on self-hosted Claude Managed Agents servers. They clone mid-sized repositories, push small fixes, read reference pages on the web and use skills. This memo records the limits that we changed and the ones that we kept.

**Concurrent Git requests: changed to 16.** `git.max_concurrent_transfers` (`CMA_GIT__MAX_CONCURRENT_TRANSFERS`) caps the Git requests that one server carries at the same time. It starts at `32` and can go as low as `1`. The cap is per server.

**Git traffic per session: changed to 2 GiB.** `git.max_session_transfer_bytes` adds uploads and downloads together for one session on one server, with a default of `8589934592` (8 GiB). When the total reaches the limit, the session's next Git requests get a `403`. This isn't a lifetime total, because the count goes back to zero each time a sandbox picks up the session. We rejected `0`, which removes the limit. Any other value must be at least `1048576`.

**Single push: changed to 50 MiB.** `git.max_push_bytes` permits `2147483648` bytes (2 GiB) per push by default, and its floor is `1048576`.

**Fetched pages: capped.** `web_tools.max_content_tokens` has no default. It limits the tokens of one fetched page that `web_fetch` hands to the model. Setting it makes `web_tools.enabled` default to `true`, which we want.

**Skill metadata: unchanged.** A skill's `SKILL.md` file can have a `name` of up to `skills.max_name_chars` characters (default `64`, never above `255`) and a `description` of up to `skills.max_description_chars` characters (default `1024`). Our skills fit.

```yaml
git:
  max_concurrent_transfers: 16
  max_session_transfer_bytes: 2147483648
  max_push_bytes: 52428800
web_tools:
  max_content_tokens: 20000
```